One pattern of support for reasoning token budgets repeats across three clouds: two deprecated models (Claude Sonnet 4.6 and Claude Opus 4.6) alongside two available ones (Claude Haiku 4.5 and Claude Opus 4.5), all through the Messages API. It describes extended thinking, requested with `thinking.type: "enabled"` and `budget_tokens`. On AWS the pattern holds for Claude Platform on AWS and Amazon Bedrock (bedrock-runtime). On Google Cloud it holds for both the Google managed and the Anthropic managed Claude Models offerings. On Microsoft Foundry it holds for the option hosted on Anthropic.